A successful response after adding a project tag value does not prove that the value is active. When the submitted text matches, exactly and with the same letter case, something already on the tag key's list, the Claude Admin API hands back that entry as it stands, and an archived entry remains archived. The way to tell is to read the `archived_at` field that the Add Project Tag Value endpoint returns. This endpoint belongs to the project tags beta for eligible Claude Enterprise organizations.